**Q: I assumed one broad scope would cover everything in the Zoom Auto Dialer API, so I could set it once and move on. Is that how it works?**

Don't count on that. According to the Auto Dialer reference in the Zoom plugin (a partner-built Claude plugin in the anthropics/knowledge-work-plugins repository), scope names in the Zoom Auto Dialer API are defined per operation, and they are frequently granular. The reference advises checking the Zoom API Hub operation page for the exact scopes before implementation.

The plugin's endpoint tables give the method, path, summary and operation ID, but no scopes. If an app calls both `ListCallLists` and `CreateProspect`, look up each of those two operations on the API Hub and note the scopes shown for each one.